The 1099-NEC 600 line is US federal law, and the currency and locale rule in Anthropic's Small Business plugin uses it to show that a legal threshold must name its law. A skill that relies on the 600 figure says it is US federal law and applies it only when the stored `Country` field is US. The rule recognises no generic "contractor threshold," since the number belongs to a regime. Deadlines work the same way: "Due 15 September" is a US federal estimated-tax date and appears only on the US path.